Yuki maintains training material for a regional bus operator and stores it in a Claude project. The collection keeps growing with route manuals, safety handbooks and onboarding guides. She has started splitting it across several small projects by hand, out of concern that a single one cannot hold everything, and now she forgets which project has which manual.

Claude projects offer a Retrieval Augmented Generation mode, abbreviated RAG, that allows for expanded project knowledge capacity. Project knowledge is the set of documents uploaded to a project for Claude to work with, so greater capacity addresses Yuki's concern directly. Before dividing her library any further, she should look at RAG mode for the project. The Claude Help Center article titled "Retrieval Augmented Generation (RAG) for projects" covers the mode in more detail.